**Are Claude progress updates available on Bedrock and other clouds? GA or beta?**

Beta everywhere. Progress updates, the notes that supported models such as Claude Opus 5.6 write as `thinking` blocks before tool calls, use the beta header `thinking-display-updates-2026-08-18`. The beta covers the Claude API, Amazon Bedrock, Claude Platform on AWS, Claude Models on Google Cloud (both Anthropic managed and Google managed) and Microsoft Foundry.

Amazon Bedrock's bedrock-runtime takes the beta in the request body, in the `anthropic_beta` array. The relevant body fragment is:

```json
{
  "anthropic_beta": ["thinking-display-updates-2026-08-18"]
}
```

The feature is also ZDR eligible, with restrictions that apply to Covered Models.